**Why a chart won't preview on the lab machine**

A graduate student, Tomás, connects Claude Desktop to his lab's Linux machine. Claude edits his scripts fine, but he can't preview a plot, attach a PDF, or save a 40 MB result file to his laptop.

The machine has SFTP turned off. A Claude Desktop SSH remote session, where the Claude Code engine runs on the remote host, can run without SFTP on Linux or macOS hosts, but these features are off:

- Image and document previews
- File attachments
- The Changes pane
- Plugins that Claude Desktop copies from the device
- File downloads, except text files up to 1 MiB

For other files, the download option is missing or fails with `Couldn't download <name>`. Tomás can still download a small text log, but the rest requires working SFTP on the host.